**Parallel tool calls in a Messages API agent**

Parallel tool calls shorten the time that users wait on an agent that uses tools with Anthropic's Messages API. The technique is to run tool calls at the same time instead of one after another. It applies to independent tool calls, meaning calls that don't rely on one another. Parallel tool calls are a fix for waiting time, and they pair with streaming, which shows users which tool Claude chose while they wait.